Some repairs to a harness do more than keep reasoning valid; they alter how the model behaves. In a Claude API preserved-thinking migration, say on Claude Haiku 5.5, those repairs call for an evaluation, safety fixes aside. A team that lacks one does not have to author test cases from scratch. It selects between 20 and 30 real conversations from those already captured and freezes them. That fixed group is the starting ingredient of the minimal eval recipe.